Orchestration patterns and endpoint path names are kept in different places in the rest-api skill of the partner-built Zoom plugin for Claude. For orchestration patterns, the place to look is the skill's `examples/` folder, though that folder is not the canonical source of path names. For discovering which Zoom Clips endpoints exist and taking inventory of them, the file to use is the Clips reference, `clips.md`.